Before any routine goes live in Anthropic's oncall-kit, Claude has to be present in the right Slack channels and the repo has to be reachable from them. A person handles both: running `/invite @Claude` in the on-call channel and in every alert channel that will be watched, and having an Owner add the repo to the channel's access bundle. This checklist starts Phase 4, Install, of the `oncall-setup` skill, a phase that cannot be run anywhere except the Slack channel.